In a chat thread, someone working on a family-history app proposes swapping a dependency. Traces of the Claude calls that summarize old letters went missing with the `anthropic` Python SDK 1.x, and a colleague recalls seeing a replacement instrumentation package with `-httpx2` at the end of its name.

That swap is not the recommended remedy. The traces vanished because SDK 1.x uses `httpx2` while the existing tool patches `httpx`. The team can keep the tool and redirect the import, before the tool or `httpx` is loaded:

```python
import httpx2

httpx2.alias_httpx()
```

These lines go at the top of the application's entry point for tracing, or in an early pytest plugin when lost mocks are the problem. Should the team still consider a `*-httpx2` package, it first needs to verify that the name is a real, populated release before depending on it.